**Q: In a script using `claude -p`, how do I pick up an earlier conversation instead of starting fresh every time?**

Claude Code's non-interactive mode (`claude -p`, also written `--print`) has two flags for this, and they choose the conversation differently. `--continue` takes whichever conversation was most recent. `--resume` takes a session ID and continues exactly that conversation.

```bash
# Most recent conversation
claude -p "Now focus on the database queries" --continue

# A specific conversation
claude -p "Continue that review" --resume "$session_id"
```

For a simple chain of prompts run one after another, `--continue` is enough. Reach for `--resume` when the conversation you want may not be the latest one. In the second command, `$session_id` is a shell variable holding the `session_id` value that the first call returned when you ran it with `--output-format json`.